At an online furniture retailer, a developer keeps a script that lists container images by name so the team knows what runs where. The script looks for `mcp-proxy` to find the component that links Claude to internal inventory tools. On a freshly installed replacement, the script finds no match.

The image name differs between generations of MCP tunnels in Claude Enterprise. The research preview's Helm chart 2 uses a proxy image called `mcp-proxy`. In the current MCP tunnel release, the proxy image is called `tunnel-gateway`. Both names refer to the tunnel's proxy, so an empty search for the old name on a current install is expected.

He should make the script match `tunnel-gateway` for current installs and keep `mcp-proxy` for chart 2 installs that still run. Anthropic signs `tunnel-gateway`, and Helm, Argo CD and Docker don't check that signature, so he verifies it before each install or upgrade.